Callum's team has enabled Claude's pull request fixing for the whole organization and set a monthly limit. For the first repository, an internal API, he wants a cautious start: Claude should act when a teammate calls for it, with a dollar ceiling on spending.

The initial setup of PR Steward for a repository does both. On the **Claude Ship** page in Organization settings, Callum clicks **Edit** beside the repository and sets **Steward** to **Manual (@claude steward)**. In that mode, a person with write access starts PR Steward by commenting `@claude steward` or adding the `claude-pr-steward-watching` label.

He then clicks **Change** beside **Steward spend cap** and enters the cap in US dollars. Callum can do this because he holds the Claude Ship Admin permission; an Owner role also works.